Mei manages her configuration with a dotfiles tool, so `~/.claude` is a symbolic link, and in one repository `.claude` is linked too. She tries to keep a many-agent Claude Code run as a command in that repository and gets an error.

She is saving a dynamic workflow, a script that orchestrates subagents (paid plans, API access and supported cloud platforms; enabled in `/config` on Pro). Before writing, Claude Code checks the destination for symlinks and reports an error instead of writing through one. The check differs by location:

* **Project:** it refuses when `.claude`, `.claude/workflows` or the target file is a symlink.
* **Personal (`~/.claude/workflows/`):** it refuses only when the target file itself is a symlink.

Her linked project `.claude` caused the error. Pressing Tab in the save dialog to choose the personal location works, because a linked `~/.claude` directory is accepted.